At lunch, Beatriz's admin announced a new company-wide starting model for Claude Code. Her long-running session showed no change all afternoon. The next morning the opposite surprised her: the model she had saved months ago was gone from her user settings.

Both effects come from the organization default model on Claude Enterprise plans (Claude Code v2.1.196 or later). Claude Code reads that default a single time, at startup. A change an admin makes while a session is open waits until the next launch.

The missing setting follows a second rule. When the organization default isn't configured to override user selection, the first interactive launch after the default changes can remove the `model` key from user settings, once, so that the new default takes effect. If Beatriz prefers her old model, she can save it again with `/model`. Without override, a saved model takes precedence over the organization default.